**How a custom skill reaches Claude through the Python SDK**

A custom skill is a package of expertise that an organization writes to teach Claude its own workflows, domain knowledge and best practices. It lives in a local directory whose only required file is `SKILL.md`. With the Anthropic Python SDK, putting such a skill to work takes two steps, as the Claude Cookbook tutorial on custom Skills (published October 15, 2025) shows: upload the directory, then refer to the uploaded skill in a message request.

The upload is a call to `client.skills.create`. Its `display_name` argument is the name that people read, and its `files` argument receives the directory's contents through `files_from_dir`, a helper imported from `anthropic.lib`.

```python
from anthropic import Anthropic
from anthropic.lib import files_from_dir

client = Anthropic(api_key=API_KEY)

skill = client.skills.create(
    display_name="My Skill",
    files=files_from_dir("path/to/skill")
)
```

The call returns a skill object that carries `id`, `display_name`, `latest_version_id`, `created_at` and `source`. Of these fields, `id` links the first step to the second.

In the second step the skill is named in the `container` parameter of `client.beta.messages.create`. The `skills` list holds an entry whose `type` is `"custom"`, whose `skill_id` is the value of `skill.id`, and whose `version` is `"latest"`.

```python
response = client.beta.messages.create(
    container={
        "skills": [{
            "type": "custom",
            "skill_id": skill.id,
            "version": "latest"
        }]
    },
    # ... rest of message parameters
)
```

The two steps use different parts of the client. Uploading goes through `client.skills`, and using the skill goes through `client.beta.messages`. The message request identifies the skill by its ID, not by its display name or its directory path.